**What kinds of numbers do the "Reading platform analytics" rules in Claude for Financial Advisors actually apply to?**

They apply to every figure and finding that a connected platform computes about a portfolio and returns. The rules live in `partials/rules/platform-analytics.md` in Anthropic's Claude for Financial Advisors plugin, which gives advisors ready-to-run workflows for Claude Cowork that draw live data from third-party tools through connectors. The stated scope names these outputs: the portfolio's allocation and its closest model, its risk, its stress scenarios, its fund health and fund ideas, and an exposure breakdown by asset class. When a connected platform calculates and returns one of those for a portfolio, these rules govern how Claude is to report it.